**Code review: a pause handler for threshold compaction**

The submitted Python code calls the Claude Messages API with Claude Opus 5.6 and beta threshold compaction, which condenses older context into a `compaction` block. The first request used `{"type": "compact_20260112", "pause_after_compaction": True}`, so the API stops after the summarization step. The handler under review follows.

```python
if response.stop_reason == "compaction":
    messages.append({"role": "assistant", "content": response.content})
    response = client.beta.messages.create(
        betas=["compact-2026-01-12"],
        model="claude-opus-5-6",
        max_tokens=16000,
        messages=messages,
        context_management={"edits": [{"type": "compact_20260112"}]},
    )
```

**What is right.** For a normal pause, this is the correct continuation. The paused response holds only the compaction block and carries the stop reason `compaction`. Appending it as an assistant message and repeating the call with the beta header and the edit lets Claude proceed from the summary.

**Comment 1: the condition is too narrow.** Safeguards can block a summary. The API pauses in that case too, but reports `refusal` as the stop reason, so this branch is skipped. Please detect the pause by looking for the `compaction` block in the response content. On a refusal, `stop_details` names the policy category when there is one.

**Comment 2: the summary is assumed to exist.** The API pauses even when it has written no summary, and the block's `content` is then `None` in Python. Nothing has captured the history at that point, so the continuation must keep the original messages. A summary blocked by safeguards calls for the same handling.

**Comment 3: the pause is unused.** Its purpose is to let you insert content blocks, such as recent messages to preserve or instruction messages, before the response continues. This handler inserts none.